When a developer marks a Claude API request as one that its customer Acme pays for, whose rates apply? Acme's do. Anthropic charges the request to Acme's Claude organization, and the developer's organization isn't billed for it. This is how charging works in Linked billing, the beta feature in which a customer links their organization to a developer's app. The document governing how such customers are charged is the Linked Billing Beta Terms.